**Decision guide: which Claude changelog entries apply to you**

Eligibility for Claude updates can depend on plan, app, deployment method, or program. Answer the questions below to see which of five changelog entries are relevant.

**Are you on a Free, Pro, Max, or Ultra plan?** If so, a single Plugins page now takes the place of the three separate tabs for Skills, Connectors, and Plugins.

**Do you use Claude's mobile apps?** A refreshed look is rolling out to them gradually, and it starts with Claude for iOS. The refresh leaves your chats, your projects, and your plan as they were.

**Does your organization run Claude Desktop through a third-party provider?** Check the version number. With version 4.16336.0 or later, you can now ask Claude for a design or a slide deck and edit the result. This feature is in beta.

**Are you an admin who manages Claude Desktop from the Enterprise Admin Console?** In that case, the console now also lets you manage Claude Code, along with Claude for Excel, PowerPoint, Word, and Outlook. Managing these additional products there is a beta capability.

**Are you considering Defense Access?** The Cyber Verification Program, abbreviated CVP, is accepting constrained product applications for Defense Access. Before applying, note the stated condition: data retention is required.